**`source` types in `marketplace.json` for GitHub-synced marketplaces**

The `source` types in `marketplace.json` say where each plugin comes from, and a GitHub-synced Claude organization marketplace (Team and Enterprise plans) accepts a narrower set of them than Claude Code does. A relative path to a plugin folder inside the marketplace repository is fully supported and is the simplest choice:

```json
"source": "./plugins/my-plugin"
```

The `github`, `url`, and `git-subdir` types are supported too. The `npm`, `archive`, and `command` types are not supported.